Halfway through a project, Yuki, a machine learning engineer, decides that the kind of workspace she picked at the start was the wrong one. She edits the existing configuration to switch kinds and sends an update, and the request is rejected.

An environment's type is fixed once it is created. The beta Environments API of the Claude platform returns the error code `invalid_config_type_change` with HTTP status 400 when `config.type` differs from the environment's stored type.

Yuki has two ways forward. To keep updating the existing environment, she leaves `config.type` matching the stored type. To work with a different type, she creates a new environment with that configuration:

```
POST /v1/environments
```

Since the type cannot change after creation, `config.type` is a choice to settle before that call.